To turn prioritized gaps under an AI regulation into assigned work, a plan lists them in two tables, "Must-do before enforcement" and "Should-do", which share one layout:

```markdown
| Gap | Fix | Owner | Due | Status |
|---|---|---|---|---|
| [gap] | [specific fix] | [name] | [date] | [ ] |
```

After the tables come Already compliant and Accepted gaps. Above them sit a role-dependent work-product header, the effective date, the enforcement start if different, and whether the company is covered as Builder, Deployer or Both. This remediation plan is the Step 5 output of the `reg-gap-analysis` skill in Anthropic's claude-for-legal AI Governance plugin.